The `meeting-notes` skill is a sample in the templates of the create-cowork-plugin skill, in Anthropic's knowledge-work-plugins repository. It tells Claude to read the transcript file the user provided and generate structured notes in five parts, then write them to a new file named after the transcript with `-notes` appended. The five parts are listed in its `SKILL.md` this way:

```markdown
1. **Attendees** — list all participants mentioned
2. **Summary** — 2-3 sentence overview of the meeting
3. **Key Decisions** — numbered list of decisions made
4. **Action Items** — table with columns: Owner, Task, Due Date
5. **Open Questions** — anything unresolved
```